The mastering job for an album finished an hour ago, and the musician is now chatting with the studio assistant about track titles. Its developer wants a cleanup step that drops background-job tooling from requests once no job is active.

One entry has to survive that cleanup. The mastering call used async tools on the Claude Messages API: it got a running result (a `tool_result` with `status: "running"`) and afterwards a late result (another `tool_result` for the same call). Both blocks are still in `messages`. Any request whose `messages` contain a running result or a late result must have the wait tool in `tools`, even after every call has ended:

```json
{ "type": "wait_20261101", "name": "wait" }
```

What counts is the content of the conversation history, and whether any work is active makes no difference. Async tools need Claude Opus 4.8 or a newer model, such as `claude-sonnet-5-6`.